A claude.ai chat that had a cost code can show no tags in a Claude Enterprise Compliance API response. One explanation is that it moved into a project: neither its own tags nor the project's are then reported on the chat, though its own come back once it moves out. Deletion, marked by a populated `deleted_at`, has the same effect, as does an organization that is ineligible for tags. In each case, and for untagged chats, the `tags` field is `{}` and not `null`.